**How Claude carries important details into later chats**

A user who mentions something important to Claude may want it available later without writing an instruction about it. Claude can handle this by writing its own notes on important things that are shared and placing them in its context for every chat. One condition applies: the feature has to be turned on for Claude to write these notes. The feature is Claude's memory, one of three ways to supply standing instructions more flexibly than global instructions.